Before widening coverage of account events in the Compliance API Activity Feed, an admin should check whether the parent organization requires SSO. Where it does, adding a domain brings the SSO requirement along for the same products, and it binds members and non-members alike as long as their address is on that domain. Someone who has not been set up in the identity provider cannot sign in afterward. The step that both starts recording account-level activities for those members and carries this risk is domain verification.